One question follows every edit that invalidates the Claude prompt cache: are cache reads holding at their earlier level? Say a team has just changed the thinking configuration of its Claude API agent. Steady reads mean the check is passed. A drop means the prefix stops matching somewhere, and the affected content is being written again at the higher write price. The feature that shows where the prefix diverged is cache diagnostics.